The Helm command finished, but the developer of a warehouse inventory agent wants evidence that sandboxes really start as ordinary containers on the reserved machines. She runs self-hosted Claude Managed Agents on Kubernetes and has just configured `runc`, the standard container runtime.

First she runs a session, so that a sandbox starts and there is a pod to inspect. Then she lists the RuntimeClass, which selects the runtime and nodes for sandbox pods, along with the pods themselves:

```bash
kubectl get runtimeclass runc
kubectl -n cma get pods -l anthropic.com/role=sandbox \
  -o custom-columns=NAME:.metadata.name,RUNTIME:.spec.runtimeClassName,NODE:.spec.nodeName
```

In a correct setup, the first command shows `runc` as the handler. The second shows the session's pod with `runc` under `RUNTIME` and one of her sandbox nodes under `NODE`. The sandbox nodes are the ones labeled `cma.anthropic.com/sandbox-node=true`.